Someone who wants to turn a description of a physical object, such as a hook or a bookshelf, into a 3D model can have Claude build that model. The result is editable: it can be revised, tested, and exported for a 3D printer. The artifact type that does this is called Claude 3D Builds, which Pro, Max, and Ultra subscribers can use in beta.